**I changed the effort on my Claude Managed Agents agent and its `inference_geo` setting vanished. I thought omitted fields were preserved on update?**

They are at the top level of the agent, but the `model` object is replaced as a unit. When `POST /v1/agents/{id}` includes `model`, its fields other than `effort` are replaced along with the object. `inference_geo`, the pin that sets which geography serves the agent's model requests, lives inside `model`. Supplying `model` without it clears the pin.

To keep the pin, repeat it whenever you send `model`:

```json
{
  "model": {
    "id": "claude-opus-5-6",
    "effort": "high",
    "inference_geo": "us"
  }
}
```

An update that doesn't include `model` at all leaves the stored object, pin included, unchanged.